**Q: What's plan B if the API bounces my `fallbacks` field? I'm on Claude Models on Google Cloud (Anthropic managed) with Claude Sonnet 5.5 and want the `"default"` form.**

Try it server-side first. Server-side `fallbacks` is in beta on this Anthropic-operated platform, and that includes the `"default"` form on Claude Sonnet 5.5:

```json
{
  "fallbacks": "default"
}
```

The `"default"` form uses the beta `server-side-fallback-2026-07-01`.

Should the API reject the field, remove `fallbacks` from the request and use the SDK's `BetaRefusalFallbackMiddleware` in its place. Keep the platform names straight while debugging: Google's Vertex AI is a separate platform, and it doesn't support server-side `fallbacks` at all.